Auditing for action-triggering instructions is the opening move when a Claude-powered app's cost is being reduced through prompt edits. The audit reads the prompt for wording that sends Claude into redundant work, such as repeating a lookup or calling a tool that the task does not require. Trimming word count comes afterward. The ordering follows from measurement on representative benchmark evals: spending tracked the number of extra actions a prompt set off, and prompt length was a weak driver as long as the text was cached. Any resulting saving should be confirmed on the app's own eval.